**Q: Can someone lay out the whole MCP round trip with Claude, start to finish?**

Here is the Model Context Protocol (MCP) tool-use flow, using GitHub as the external service. The MCP client is your server's bridge to the MCP server, which provides the tools.

1. The user sends a question to your application server.
2. The MCP client sends `ListToolsRequest` and receives `ListToolsResult`.
3. Your server sends Claude the query plus the tools.
4. Claude responds with a tool use request.
5. Your server asks the MCP client to run the tool, and the client sends `CallToolRequest` to the MCP server.
6. The MCP server calls GitHub.
7. The MCP server returns the data in `CallToolResult`.
8. Your server sends the tool result to Claude.
9. Claude's final response goes through your server to the user.